The finance lead at a veterinary clinic network refuses to add another vendor invoice. The appointment system already runs on Microsoft Azure, and the engineers control who can call what through the cloud's identity and access management (IAM). They want Claude to draft visit reminders without leaving that setup.

Claude is available through cloud platform APIs on AWS, Google Cloud, and Microsoft Azure. These are integrated with the cloud provider's billing and IAM, and code authenticates with that platform's own credentials. They are best for existing cloud commitments, specific compliance requirements, or consolidated cloud billing, and the last of these is the clinic's reason. On Azure, the platform is Microsoft Foundry.

There is one check to make first. Feature availability and timing vary by platform, so the team confirms that each feature it needs is offered on Microsoft Foundry. The first-party Claude API is the option for full feature access.